**Error rate is zero, but saved documents are sometimes short. Where would you look?**

*TypeScript service on the Claude API. The `save_document` tool has `eager_input_streaming: true`, so its input streams unbuffered.*

Look at the parsed tool input, because a zero error rate proves little here. The TypeScript and Python SDKs accumulate the `partial_json` fragments with a tolerant partial-JSON parser. When the input is malformed, that parser often returns a silently truncated object and raises nothing. An unescaped quote inside a string value ends the string early, and trailing garbage is dropped. A document containing such a quote therefore reaches your code looking like a shorter, well-formed value. Never count on an exception to flag the problem. Validate the parsed input against the tool's schema before running the tool, and run tools only when `stop_reason` is `tool_use`.